`usage`, `stop_reason` and `model` belong in the per-case record kept by an eval runner, the script that runs a Claude app on each test input. The eval report depends on them to derive cost and to flag truncation, and it can do neither when they are absent. Some entry points (the function, endpoint or script that produces the app's output) are streaming proxies or wrappers that don't surface these fields. The remedy in that case is a small additive change to the final event so that it exposes them.